Revealing a tooltip or dropdown without clicking is the job of `hover` in Anthropic's Browser Automation Demo (claude-quickstarts, `browser-use-demo`). Fine-grained control comes from `left_mouse_down` and `left_mouse_up`, and a drag from start_coordinate to coordinate from `left_click_drag`. Clicking has five forms: `left_click`, `right_click`, `middle_click`, `double_click` and `triple_click`. Together these are the mouse actions that the demo shares with computer use, and they take either a `coordinate` or an element reference, `ref`.